**Q: Belt and suspenders: can I install the refusal-fallback middleware and also pass `fallbacks` on my Fable 5 requests?**

Not on the same client. The Anthropic SDK refusal-fallback middleware, which retries refused Claude Fable 5 turns client-side, is mutually exclusive with the server-side `fallbacks` parameter, so use one or the other. If an app that installs the middleware also needs to send a server-side `fallbacks` request, it must use a separate client instance without the middleware. In Python:

```python
from anthropic import Anthropic, BetaRefusalFallbackMiddleware

middleware_client = Anthropic(
    middleware=[BetaRefusalFallbackMiddleware([{"model": "claude-opus-4-8"}])],
)
plain_client = Anthropic()

response = plain_client.beta.messages.create(
    model="claude-fable-5",
    max_tokens=1024,
    messages=[{"role": "user", "content": "Hello, world"}],
    betas=["server-side-fallback-2026-06-01"],
    fallbacks=[{"model": "claude-opus-4-8"}],
)
```